Amazon Bedrock has its own retirement date for Claude Opus 4.5. Anthropic's deprecation notice of November 23, 2026 reported that AWS lists May 23, 2027 for the model on Bedrock. That falls later than January 22, 2027, the date on which Claude Opus 4.5 retires on the Claude API.